Turning on the egress gateway, the `cma-egress` proxy that carries sandbox traffic to the internet in self-hosted Claude Managed Agents, adds a check for custom images. Ask whether your sandboxes run an image that you built yourself. If they do, look at how that image starts the worker, because with the gateway enabled the worker must be started through `cma-with-egress`.